**Q: I'm logging Monitor results and see a `persistent` key. Does that mean I can get a watch that never expires? What else comes back?**

There is no such watch. In the Claude Agent SDK for Python, `persistent` in the `Monitor` tool's output is typed `bool | None`, and its value is False because every watch has a deadline.

The output has four keys:

```python
{
    "taskId": str,
    "timeoutMs": int,
    "persistent": bool | None,
    "keptInSandboxByCheck": bool | None,
}
```

`taskId` identifies the background monitor task. `timeoutMs` is the effective deadline of the watch in milliseconds; it can be lower than the `timeout_ms` that was requested, since the effective deadline tops out at 1800000. The last key, `keptInSandboxByCheck`, holds a boolean or None.